The inventory-planner skill belongs to Anthropic's Small Business plugin, published as `small-business` in the GitHub repository anthropics/knowledge-work-plugins. One of its reference files, `data_sources.md`, describes where sales and stock figures come from: Shopify, Square, NetSuite or CSV files. The same file lists what has to be in the data before any of the inventory math is trustworthy. When a required field is missing, the skill has Claude ask the owner for it once and remember the answer.